**Letting Claude answer "how far along is it?"**

A user asks how much of a long data import is done. Claude can answer from output that the application passes along mid-job. With async tools on the Claude API, the application sends another `tool_result` for the same call and marks it `running`. It includes the job ID, the output that is new since the last result, and wording that makes clear the import is still going. This kind of late result is called a progress update.

```json
{
  "type": "tool_result",
  "tool_use_id": "toolu_04",
  "content": "Job 31: still importing, 6 of 20 files loaded so far.",
  "status": "running"
}
```